The Intuition Pumps skill in Anthropic's bio-research plugin lists seven key principles to remember when choosing a scientific problem. In order, they are Reversal of Polarity, Comparison Shopping, Fix One Parameter at a Time, Think in Ensembles, Balance Logic and Technology, Systematic Over One-Off, and Dynamic Over Static. They appear in `01-intuition-pumps.md`, a reference file of the plugin's scientific-problem-selection skill.